A Tier 7 export specification is what the Claude for Manufacturing `custom-connector` skill produces at the last rung of its seven-tier access ladder, the scheduled export. It is meant to be complete enough to hand to the customer's IT department as-is. It gives exact fields with types and units, format, encoding, naming convention, landing path, cadence, and what to do about late or corrected records. No follow-up call should be needed to fill in something the skill should already have asked.